**Q: I added `slack_channel_id` to my list-channels call in the Claude Tag API, and now `limit` and `page` seem to do nothing. Why?**

That parameter turns the list request into a lookup of a single channel, and a lookup doesn't page. The API disregards the cursor and any valid `limit`, and it returns no cursor. In Python:

```python
import anthropic

client = anthropic.Anthropic()

channels = client.beta.organization.claude_tag.slack_channels.list(
    slack_workspace_id="T01ABCD2EFG",
    slack_channel_id="C01ABCD2EFG",
)
```

As a query parameter, `slack_channel_id` takes Slack's own channel ID, which begins with `C` or `G`. Passing the API's `slch_` ID there returns `400`. Remove the parameter to page through the workspace's channels again. The Claude Tag API is in beta and limited to Claude Enterprise organizations.